An appliance maker's support bot sends the same product manual to Claude Haiku 5.5 with every customer question. The developer wants to estimate what reusing that repeated text would cost, compared with paying the regular input rate each time.

Prompt caching fits this case. A cache write stores prompt content, and a cache read reuses it. On Claude Haiku 5.5 the prices per million tokens (MTok) depend on prompt length:

| Operation | Up to 100,000 tokens | Over 100,000 tokens |
| :-- | :-- | :-- |
| 5-minute cache write | $0.125 | $0.625 |
| 1-hour cache write | $0.20 | $1 |
| Cache read | $0.01 | $0.05 |

Regular input costs $0.10 / MTok in the lower tier and $0.50 / MTok in the upper, so a read on this model costs a tenth of base input. For a 40,000-token prompt, he uses the "Up to 100,000 tokens" column. The minimum cacheable prompt length on Claude Haiku 5.5 is 512 tokens.